`vaults.verify` is the Google Cloud IAM permission for checking an MCP OAuth credential stored in a vault on Claude Models on Google Cloud (Anthropic managed). It authorizes a single route, `POST /v1/vaults/{vault_id}/credentials/{credential_id}/mcp_oauth_validate`. The predefined roles `roles/claude.admin` and `roles/claude.user` hold it, while `roles/claude.viewer`, which has only `get` and `list` permissions, does not.